Multiagent orchestration, the Claude Managed Agents feature that lets one agent coordinate with others within a session, is in beta on every model. It requires the beta header `managed-agents-2026-04-01`. The feature is offered on the Claude API, Claude Platform on AWS, Claude Models on Google Cloud (Anthropic managed), and Amazon Bedrock. On Amazon Bedrock, the `multiagent` block is limited to the `coordinator` type and advisor models aren't available.